**When "Bedrock" appears in memory result type names in the Go SDK**

Anyone declaring Go variables for results from a Bedrock memory store needs to know whether the type name includes "Bedrock", and in anthropic-sdk-go the answer depends on the beta service. Memory versions carry the word: `client.Beta.Bedrock.MemoryStores.MemoryVersions` works with `anthropic.BetaManagedAgentsBedrockMemoryVersion`. Memories omit it: `client.Beta.Bedrock.MemoryStores.Memories` gives back `anthropic.BetaManagedAgentsMemory` for a single memory, `anthropic.BetaManagedAgentsMemoryListItemUnion` for list items, and `anthropic.BetaManagedAgentsDeletedMemory` after a deletion.

```go
var versions *pagination.PageCursor[anthropic.BetaManagedAgentsBedrockMemoryVersion] // MemoryVersions.List
var memories *pagination.PageCursor[anthropic.BetaManagedAgentsMemoryListItemUnion]  // Memories.List
```